`text_editor_20250429` is the release of the text editor tool for Claude 4, dated April 29, 2025. The text editor tool gives Claude commands for viewing, creating and editing files. This version dropped one command, `undo_edit`, and retained all other capabilities, so `view`, `create`, `str_replace` and `insert` remained. The release also updated the tool's name so that it reflects an architecture based on `str_replace`, the command that replaces exactly matched text.